Claude for commerce ships three kinds of material in its open-source blueprint for a shopping agent and a merchant agent. Each agent has a working implementation on the Messages API, on the Claude Agent SDK, and on Claude Managed Agents. Runnable examples cover retail, travel, telecom, and entertainment. A Claude Code plugin scaffolds the same design against your own systems. The GitHub repository at github.com/anthropics/commerce-agents holds the code, the setup instructions, and the safety documentation.